**I made a deck in Claude this morning and my manager says she can't open it. Aren't new decks visible to the team automatically?**

They aren't. Claude Slides lets you share and edit a deck with your team directly in Claude, but other people can't open a new deck until you share it. Click Share, add the people you want, such as your manager and your sales engineer, and give them edit access. Once you've done that, each of them can work on the deck in Claude, either by changing a slide themselves or by leaving a comment that asks Claude to make a change.